**Q: I'm new to coding agents. In IDC's study, people still made the important calls while Claude Code took on routine tasks, correct?**

Correct. The four organizations in the IDC Business Value Solution Brief for Claude Code, a study sponsored by Anthropic, gave Claude Code more of the routine work of the software development life cycle (SDLC). Product direction, prioritization, compliance decisions, and other critical work stayed with their employees. The study itself identified product direction, prioritization, and compliance among the areas where human judgment still matters most. IDC conducted its interviews in Q1 and early Q2 of 2026, and Anthropic shared the findings on December 3, 2026.